**Review questions for a finished S&P Global IB/M&A tear sheet**

These questions test a draft against the Investment Banking / M&A reference of the tear-sheet skill in S&P Global's partner-built plugin (GitHub repository anthropics/financial-services).

**Does Trading Comps show more than multiples?** It should. The peer comparison table has four rows: EV/Revenue (NTM), EV/EBITDA (NTM), Revenue Growth % and EBITDA Margin %, where EV is enterprise value and NTM means next twelve months. Columns cover the company, each comp (comparable company) and a Peer Median. Bankers use valuation and operating figures in combination.

**Are the multiples forward-looking?** If the tools returned NTM figures, they must be in the table. Bankers price deals on forward earnings, so a trailing-only view is called a significant gap when forward data exists.

**Can a reader find deal values at a glance?** The company's own deals appear under Date, Target / Divested, Deal Value ($M), Type and Rationale, with Type being Acquisition or Divestiture. Values merged into Notes or Rationale fail the check, because bankers scan for numbers. An empty search yields the line "No disclosed transactions in the last 5 years."

**Does it stop at two pages?** A third page is not allowed. Overflow is removed one complete step at a time: Ownership Snapshot is omitted; Comparable Sector Transactions goes, though the company's own M&A remains; Business Relationships shrinks to 3 competitors and 2 each of suppliers, partners and customers, described in parentheses only; Net Debt/EBITDA moves from Capital Structure into one Financial Summary row; and Trading Comps drops to 3 peers.